**Setting Claude Code preferences from a phone or a script**

*I'm often away from my desk, driving Claude Code from the Claude mobile app. I assumed `/config` only works in an interactive terminal. Could I flip `autoContinueAtUsageLimit` on remotely?*

Your assumption is too narrow, but that particular setting won't work this way. The `key=value` form of `/config`, such as `/config theme=dark`, works in non-interactive mode (`-p`) and from the Claude mobile app via Remote Control.

What that form can't do is turn on a setting that needs your confirmation in the panel, and `autoContinueAtUsageLimit` is one of those. To enable it, open the Settings interface with `/config` and confirm it there.